Does an existing Anthropic account's configuration extend to Claude calls made through a Google Cloud project on the Anthropic-operated platform? It does not. A Zero Data Retention arrangement stays with the organization that has it, and workspaces and Console settings are likewise not copied. The reason is that setup produces a new, separate Anthropic organization whenever a company adopts Claude Models on Google Cloud (Anthropic managed).